A prompt author who wants every company profile from Claude to look alike has two options. One is a paragraph of rules about which headings to use and in what order. The other is a single model profile pasted into the prompt for Claude to follow. The second option is the more effective route to consistent output, because showing the desired result works better than describing it abstractly. Anthropic lists this approach among its output consistency techniques under the name constraining with examples.